A leftover provider-specific setting is not ignored by a self-hosted Claude Managed Agents server. If you set something meant for one provider, store, or secret manager while the server uses a different one, the server doesn't start. When copying settings between deployments with different backends, remove the ones that don't match. You can recognize them in the configuration reference by labels of the form "`bedrock` only".